supersql-app is the skill in the Supersql Claude plugin that is about the Supersql app itself. It describes the app as a SQL client and database client available for Mac, iPhone and iPad, working with Postgres, SQLite, DuckDB and data files. In the app, a folder opens as a project, and the data files inside it appear as tables.